Command output in Claude Code is treated just like a file that Claude has read: it is added to the conversation and stays there for the rest of the session. For that reason, Lydia Hallie's article "Maximizing the value of your Claude Code sessions" (August 14, 2026) gives two options for noisy commands, meaning those that print a lot of output. The user can add quiet flags to them, or have them run in a subagent.